# The crash reporter that saves whole requests

When a handler throws, the error-tracking middleware at an event ticketing company attaches the full request body to a shared log stream. The same middleware now wraps the company's AI security server, the HTTPS service that returns allow or deny verdicts for Inference hooks on Claude Enterprise.

File checks (beta) make that habit risky. A file frame, sent when a member uploads a covered file, has three parts that can hold personal data: `actor`, which can include an `email_address`, then `file_name` and `content`, which can be the entire file in base64. All three should stay out of general-purpose logs.

Strip them in Python before the report leaves the process:

```python
import copy

def redact(frame):
    safe = copy.deepcopy(frame)
    safe.pop("actor", None)
    safe["file"].pop("file_name", None)
    safe["file"].pop("content", None)
    return safe
```

The frame's `request_id` remains in the report for tracing the failure.